Before a refactor, Anselm has Claude Code draw up a plan. The plan is mostly fine, but it touches a module he wants left alone. He doesn't want to accept it, and he doesn't want to turn it down without explaining why.

Claude Code 2.0.57 added a feedback input when rejecting plans, allowing users to tell Claude what to change. Anselm rejects the plan and types his note about the module into that input, so the rejection carries his instructions with it.

His teammate, who uses the VSCode extension, got something from the same release. Version 2.0.57 added streaming message support in VSCode for real-time response display, which means responses show up as they are produced.